Adding a new package to the official C# SDK for the Claude API takes several edits. It needs an entry in `release-please-config.json`, another in `.release-please-manifest.json`, and a line in the hand-maintained index at the root `CHANGELOG.md`. Version numbers (`VersionPrefix` and the manifest) and the per-package changelogs under `src/*/CHANGELOG.md` are otherwise the work of release automation. Whether a project ships at all depends on one file in anthropics/anthropic-sdk-csharp: only what is in the root `Anthropic.sln` is built, packed and published.